**If I turn off "all workspaces" on a federation rule and give it one `workspace_id`, it works in exactly that one workspace, correct?**

Not necessarily. The method is right: with the Anthropic Terraform provider, you restrict an `anthropic_federation_rule` by making both of these changes in the same apply.

```hcl
applies_to_all_workspaces = false
workspace_id              = "wrkspc_00000000000000000000000"
```

After that apply, though, the rule is enabled in whichever workspaces appear on its `workspace_ids` list, and that list can hold more than the workspace you set. Each `anthropic_federation_rule_workspace` resource adds a workspace, and so does someone enabling the rule elsewhere outside Terraform. Look at `workspace_ids` to learn the rule's real coverage.